**Verifying the statistics behind a genomic analysis**

Trusting a gene expression result, and describing to reviewers how it was obtained, both depend on knowing whether the statistical methods suit the type of data. When Claude has performed the analysis, the researcher can check this directly by asking about its computational methods. Two phrasings serve the purpose in a Claude conversation: "explain your analytical approach" and "show me the code".